**Q: Can anyone with a Claude Console login start using self-hosted Claude Managed Agents, or is it gated?**

It's gated: self-hosted Claude Managed Agents requires access. If your company doesn't have it yet, contact your Anthropic account team to request it. You may not need a new request, though. When you belong to a Claude Console organization that already has access, sign in to the Claude Console at https://platform.claude.com and switch to that organization. For someone who belongs to several organizations, the one to select is the one that was granted access.